A single oversized file or tool output can defeat summarization in Claude Code: every time the conversation is compacted, the context fills right back up. Rather than repeating the cycle endlessly, Claude Code gives up on auto-compacting after a few tries and reports the problem. The message shown in that case is the thrashing error for auto-compaction.